A business owner who wants documents delivered in Notion can have Anthropic's Small Business plugin create them there through the Notion connector. The owner names where each page goes, existing pages are never written over, and the write rules come from `shared/artifact-style.md`. A missing connection does not stop the work: when Notion is unavailable during a run, the plugin's instructions have Claude mention it and deliver the HTML artifact, a styled page in the conversation. This behavior is selected by the stored preference value `notion`.